# How to Read the Figures in Anthropic's Claude Cowork Study

Anthropic's article "How people are using Claude Cowork" reports percentages for different kinds of work. These four steps help in quoting them accurately.

**1. State the window and the scale.** The data was gathered between May 11 and 31, 2026. It covers 1.2 million sampled sessions, anonymized and aggregated, from more than 600,000 organizations.

**2. Say how the labels were assigned.** An automated system classified each session into a 20-category taxonomy of work. Anthropic collected the data with a privacy-preserving analysis tool that keeps all user information anonymous. No human analyst read any individual session, and Anthropic worked only with aggregate category-level statistics.

**3. Quote shares, never volumes.** Sessions were collected at a capped rate, meaning a fixed maximum number per hour, and not as a fixed percentage of traffic. Every number in the report is therefore a share of sampled sessions. The 1.2 million figure is the size of the sample and does not measure total Cowork usage.

**4. Apply the same wording to small categories.** Outside the top eight categories, each one made up less than 4% of the data set. Personal assistance stood at 3.8%, education at 2.4% and meeting intelligence at 1.8%.

An accurate sentence reads: "Education accounted for 2.4% of the Claude Cowork sessions that Anthropic sampled from May 11–31, 2026, as labeled by an automated classifier." A sentence that turned 2.4% into a count of all education sessions on Cowork would be unsupported, because the rate cap breaks the link between sample size and traffic.